**Q: Why did my Claude app's eval score shift when nobody committed anything, and what should I judge today's change against?**

Drift of a few points between measurement days is common even with identical code, so an old baseline number is an unreliable gate when hill-climbing on an eval. If time or an environment change separates the baseline from the current round, run a no-change control: score the app without the candidate change alongside the candidate. Then make the keep-or-revert decision against the control's score and leave the stale baseline number out of it. Where a stochastic build sits between your change and the score, the control has to re-run that build too.